Inheriting a colleague's eval for a Claude API application raises the question of whether it is safe to build on. Writing a fresh one raises a different question, namely what the runner, grader and case set must get right from the outset. One document answers both, the eval health checklist. It verifies the inherited eval before further work depends on it, and it sets the requirements that the new eval should meet by default.